Before signing a lease, a veterinary technician wants to know how much room is in her monthly budget. She also wonders whether she should be putting spare cash into stocks.

Personal Finance in Claude, introduced by Anthropic on November 5, 2026, suits the first question and not the second. It is meant to help people understand their money, and it isn't designed to give investment advice.

On the budget figure, Anthropic warns that Claude can make mistakes in its answers and recommends two checks. One is to ask Claude which transactions are behind a number, so she can see what was counted. The other is to check important figures with her bank. A number that decides whether she commits to a lease is one to verify both ways.